**Lost my local copy of a PDF. Can I pull it back from Anthropic?**

*I uploaded it to the Claude Files API last month and still have the ID.*

No. A file that you upload has `"downloadable": false` in its metadata, and a download request for it fails with a 400 "not downloadable" error. You can still reference it by `file_id` in requests, but its content can't be fetched back.

Downloads are for generated output: files created by skills or the code execution tool, and files that a Managed Agents agent writes to `/mnt/session/outputs/`. With the `file_id` of such a file, the Python SDK call is:

```python
file_content = client.files.download(file_id)

file_content.write_to_file("downloaded_file.txt")
```